Where a third-party tool is hosted, and whether Anthropic confirmed it, are separate questions for an Inference hooks AI security server at a Claude Enterprise organization. The location is reported for only some tools, as scheme, host, and non-default port, and may be `localhost` or a private address; when it's absent, treat it as unknown and don't assume safety. This is `tool_info.origin`. Confirmation is a flag always paired with it: `true` requires that Anthropic itself connects to the server, while `false` just means unconfirmed. That flag is `verified_origin`.